Every time Lucia, a structural biologist, asks an AI for experiment ideas, she gets suggestions that could come from any introductory text. When she does explain her project, she has to type it all again the next day. The Claude Academy course AI Fluency for Scientists (beta) names the cause: AIs tend to give generic answers unless they have context about your work. Its remedy has two parts. Give the AI your research, your methods and your goals, and then make that context persist between sessions. The part titled "Give AI the context and goals it needs" teaches both. By its end, Lucia would have an AI that already knows her research, methods and goals, plus five experiments to try with it.